**Name and description of a custom tool**

The name and the description are the first two arguments of a custom tool in the Claude Agent SDK, whether you use `@tool` in Python or `tool()` in TypeScript. The name, such as `get_temperature`, is a unique identifier that Claude uses to call the tool. The description, such as "Get the current temperature at a location", states what the tool does, and Claude reads it to decide when to call the tool.